**Q: When a script manages our Claude Console org with an `org:admin` token, who is it acting as? Can I store the token like a key and reuse it for prompts?**

The token acts as a person or as a service account. That sets it apart from a Console Admin API key, which belongs to the organization and not to any person.

Don't plan on storing it the way you would a key: a token with the `org:admin` scope is short-lived, whereas the key is a stored secret.

As for prompts, a token whose only scope is `org:admin` can't call Claude. That scope is for managing the whole Claude Console organization, so sending messages takes a credential meant for calling Claude, such as a Developer API key.